A script that builds a recurring report on how staff use Claude under Claude Enterprise needs an API, since the Analytics dashboard in claude.ai presents that picture to a person viewing it. The matching choice for code is the Analytics APIs. They should not be confused with the similarly named Usage and Cost Analytics API, whose subject is token usage and cost for Claude Console and Claude Enterprise organizations.